**Same laptop, two setups**

*I use `ant` with a profile for our Claude API account. Can it stay set while I call Claude Models on Google Cloud (Anthropic managed)?*

Unset it first. Before using the `ant` CLI with this platform, none of these should be set: an API key, an authentication token, a configuration profile named by `--profile` or `ANTHROPIC_PROFILE`, or any Anthropic federation variable.

```bash
unset ANTHROPIC_PROFILE ANTHROPIC_FEDERATION_RULE_ID \
  ANTHROPIC_ORGANIZATION_ID ANTHROPIC_SERVICE_ACCOUNT_ID \
  ANTHROPIC_IDENTITY_TOKEN ANTHROPIC_IDENTITY_TOKEN_FILE
```

A leftover credential can be used in place of your Google Cloud settings. It can also stop the CLI with an error, for example when the profile doesn't exist or only some federation variables are set. With more than one credential present, the CLI prints a note naming the one it uses.